Noah has just built an MCP server for a camera store in which browsing should need no account while order history does, a design called lazy authentication. He wants proof that anonymous browsing works before he involves Claude at all.

A terminal and `curl` are enough. He sends a `tools/call` request for a public tool with no `Authorization` header, and `-i` makes the status line print:

```bash
curl -si http://localhost:3000/mcp \
  -H 'Content-Type: application/json' \
  -H 'Accept: application/json, text/event-stream' \
  -d '{"jsonrpc":"2.0","id":1,"method":"tools/call","params":{"name":"list_products","arguments":{}}}'
```

The URL and the tool name `list_products` are example values, and Noah substitutes his own. A correct server answers `200 OK` with the JSON-RPC tool result and no `WWW-Authenticate` header. That response shows that Claude will be able to call the tool before the user signs in, with no prompt.